The MCP gateway, one authenticated endpoint in front of a company's MCP servers, is useful beyond a single agent, according to Anthropic's article "Don't let infrastructure slow down your agent build" (December 14, 2026). The same gateway can serve every AI tool in the company, such as Claude.ai. Because every tool call passes through it, each call and its response can be recorded there and added to logs and transcripts. The article adds a limit: the gateway routes calls, but the tools behind it decide how well the agent works.